Where does "a bit shaky" turn into "worth a warning"? Aiko, writing a Windows app for remote music lessons, needed a cutoff. The `QualityMonitor` example in the Zoom plugin for Claude's Windows Meeting SDK guide counts a `ConnectionQuality` value, the enum that the quality methods return, as poor when it is `<= Conn_Quality_Bad`. The enum lists `Conn_Quality_Unknown` and `Conn_Quality_Very_Bad` ahead of `Conn_Quality_Bad`, while `Conn_Quality_Not_Good` comes after it.

Its `CheckQuality()` method applies the test to video and audio separately, and one poor direction is enough to print the warning. The four variables hold the sent and received quality readings:

```cpp
if (videoSend <= Conn_Quality_Bad || videoRecv <= Conn_Quality_Bad) {
    std::cout << "[!] Video quality issues detected" << std::endl;
}
if (audioSend <= Conn_Quality_Bad || audioRecv <= Conn_Quality_Bad) {
    std::cout << "[!] Audio quality issues detected" << std::endl;
}
```

If Aiko's outgoing audio is poor while video is fine, only the audio line appears.